**Invoice extraction where every value links to its evidence**

*New here. I need vendor, total and due date from invoices using `claude-opus-5-6`, and reviewers want to see the passage behind each value. What approach works?*

Enable citations on the invoice's document block and ask for a line-based answer. Structured outputs aren't an option, because the Claude API returns a 400 error when they are combined with citations. Send a prompt like this after the document:

```text
Extract these fields from the document: vendor, total, due_date.
Answer with one line per field in the form "field: value", and cite the document for each line. After the colon, write only the value, with no explanation or quotation.
```

Your code then splits the lines into names and values and attaches the returned citations. Verify that each field has both a value and a citation, since neither is guaranteed.